`org_chat_cowork_unified_enabled` and `org_chat_cowork_unified_disabled` are activity types in the Claude Compliance API. Both concern a single organization setting, the one for the unified Chat and Cowork experience. The first type records that the setting was turned on, and the second records that it was turned off. Either name can be passed in the `activity_types[]` query parameter of `GET /v1/compliance/activities` to list those events.